Hunting for a separate "Python runner" to enable, the developer of a family-tree app comes up empty. She wants Claude to write a script that finds duplicate ancestors, try it, fix any bug, and try again.

No extra switch exists, because the code execution tool on the Claude API already covers this. Adding `{"type": "code_execution_20250825", "name": "code_execution"}` to `tools` automatically gives Claude two capabilities. File operations let it create, view and edit files, including code. Bash commands let it run shell commands in the sandboxed container, where Python is pre-installed.

Python work is the combination of the two: Claude writes the script with the file operations sub-tool, then launches it with a Bash command. Since any mix of the capabilities is allowed within a single request, Claude can create the deduplication script, run it, edit it and run it again before giving its answer.